**Q: Overqualified applicants and angry replies to rejections: does hiring-screener handle those automatically?**

No, it hands both to the owner. The hiring-screener skill in Anthropic's Small Business plugin says that being overqualified is not a rejection reason on its own and calls it a conversation. Claude is told to flag such an applicant for the owner rather than decide.

When a candidate sends an angry reply to a decline, the skill tells Claude to draft nothing automatically. Claude's instruction is to show the reply to the owner, who decides whether to respond at all.